**Q: How does the patent mode of `/ip-legal:infringement-triage` relate to the plugin's freedom-to-operate skill?**

The two are mirror images. In the ip-legal plugin of Anthropic's claude-for-legal repository, the patent mode of the infringement-triage skill routes to the freedom-to-operate (FTO) skill for the detailed framework:

```
/ip-legal:fto-triage
```

Both use the same claim charts, the same doctrine-of-equivalents flag, and the same all-elements rule. The difference is the product being examined: infringement triage applies the framework to an accused product instead of one's own. One check comes first. If the asserted patent's number has a `D`, `RE` or `PP` prefix, the skill branches according to that prefix.